Motion Creative Analytics is a Claude marketplace plugin for Meta ad data, and its listing describes a research use alongside the analysis of a user's own ads. Users can, the listing says, "Research competitor ad libraries for trends and inspiration." The same description names three kinds of material that the plugin gives access to: demographic breakdowns, creative transcripts and performance reports.